**When Claude Sonnet 5.5 will not drop stale thinking blocks for you**

In one Claude Sonnet 5.5 thinking mode, a client that edits earlier turns must remove the `thinking` blocks itself, from the edited turn on, or else never edit and only append. The Claude API's `drop_block` behavior is unavailable there, since adding `block_binding` to the request triggers a 400. Visibility remains: sending just the preserved-thinking beta header makes an error-free response list each failed block as `thinking_mismatch_allowed`. The mode in question is the thinking type `"between_tools"`, which Claude Sonnet 5.5 uses in place of `"disabled"`.